**I'm new to this and just want to check an invite from my terminal. Can you give me a command that I can paste?**

Use curl against the Claude API's Get Invite endpoint, a beta organization endpoint that retrieves one organization invite by its ID:

```bash
curl https://api.anthropic.com/v1/organizations/invites/$INVITE_ID \
    -H 'anthropic-version: 2026-10-21' \
    -H "Authorization: Bearer $ANTHROPIC_API_KEY"
```

Two shell variables need values before you run it. `INVITE_ID` holds the ID of the invite, such as `invite_015gWxCN9Hfg2QhZwTK7Mdeu`, and `ANTHROPIC_API_KEY` holds your API key. The `anthropic-version` header is optional for this endpoint, and the command above sets it to `2026-10-21`. On success the API answers with status 200 and the invite as JSON.